**Answering from both internal documents and the live web**

An application can give Claude its own retrieved documents and live web access in a single Claude API request. Doing so removes one option. Normally the application's search results may all have citations switched off, which is the default, or all switched on. With the web search tool enabled in the request, only the second choice remains. Every `search_result` content block must then set `"citations": {"enabled": true}`, whether it sits directly in a user message or inside a tool result.